**I've been restarting Claude Code every time I add a skill, because I figured that's the only way it notices new ones. True?**

No. Claude Code 2.1.152 added the `/reload-skills` command, which re-scans skill directories with no restart of the session.

If a `SessionStart` hook installs your skills, that release also let the hook return `reloadSkills: true`. This triggers the re-scan, so skills the hook installed are available in the same session. In addition, 2.1.152 let `SessionStart` hooks set the session's title through `hookSpecificOutput.sessionTitle`, both on startup and on resume.